**Why an MCP Inspector flag cannot be assumed to exist in every mode**

A flag that works in one mode of the MCP Inspector, used for testing Model Context Protocol (MCP) servers, is not guaranteed to be defined in another, because the Web, CLI and TUI clients differ in the flags they define. The cause is ownership. The `mcp-inspector` launcher handles only mode selection (`--web`, `--cli`, `--tui`) and help, and everything else is left to the client. That client-owned group includes the OAuth flags, `--method`, `--transport`, `--server-url`, `--config` and `--catalog`.